An associate general counsel is weighing a drafting tool and has three practical questions. How will she know which citations to check? How does it handle privilege labels? Could it send or file something on its own?

The README for the Corporate Counsel Plugin (`corporate-legal`) in Anthropic's claude-for-legal repository describes one guardrail for each question. Citations are tagged by source, so the lawyer can see which came from a research tool and which need checking. Privilege markers are applied conservatively, so that, in the README's words, "nothing waives by accident." Consequential actions, which the README lists as filing, sending and executing, are gated behind explicit confirmation. These guardrails support the plugin's basic rule that each output is a draft for attorney review, with a lawyer verifying and deciding.